**A note to the engineer inheriting our chat backend**

You are taking over a service that calls Claude Mythos 5.1 through the Claude API. That model has preserved thinking: every `thinking` block carries a `signature` tied to the `system` prompt, the `tools` and the earlier messages, and the API checks that record whenever we send the block back.

Our compactor keeps a tail. When a conversation grows long, it summarizes the old turns and replays the newest ones verbatim. That rewrites the history in front of the retained thinking. Keep-tail compaction, like background compaction, has no natural append-only form unless the `compact-2026-09-04` beta (on-demand compaction) is in use, and we do not use it. No code fix was available, so we measured what the shape costs and picked a setting.

The setting is `prefix_mismatch_behavior`. Production has two choices, `"error"` or, as a stopgap, `"drop_block"`, and either one has to be written explicitly under the header that enables the field. We run `"drop_block"`. After a mismatch the request is still served, and the price is the reasoning that follows the edit point. Users keep chatting with a degraded context instead of seeing a failure.

Please keep the mismatch logging in place whichever value the service runs with. We log the `input_transformations` entries, and we log the 400 errors for any configuration where mismatches fail the request.

If you want to adopt the compaction beta, check the platform documentation first for the models and platforms that it supports, and then measure its append-only form as one more scheme beside the current one.